**UI during thinking: the options**

UI during thinking means showing something on screen while a Claude API agent thinks, which is recommended whenever someone follows along. The thinking `display` value `"summarized"` streams a summary. The beta value `"updates"` (header `thinking-display-updates-2026-08-18`) returns progress notes. A status line naming the running tool, such as "Searching the ledger…", needs no API setting. Sonnet 5.5's `thinking: {"type": "between_tools"}` clears the empty screen differently, by skipping the up-front think; it works only at high effort or below, and accuracy should be checked on evals.